`CMA_orchestrate_issue_to_pr.ipynb` is a guided tutorial for Claude Managed Agents in anthropics/claude-cookbooks. It runs the chain issue → fix → PR → CI → review → merge through a mock `gh` CLI. The notebook teaches multi-turn steering and shows how to recover mid-chain from a CI failure and from a review comment. A sidebar explains how to swap the file mount for a `github_repository` resource against a real repo, and that sidebar needs `GITHUB_TOKEN` set.